**Changing an existing memory in a Bedrock memory store from Go**

Modifying a memory that is already in a Bedrock memory store is done with a POST request to that memory's own path, `/v1/memory_stores/{memory_store_id}/memories/{memory_id}`. The anthropic-sdk-go library for Go wraps this request in the beta method `client.Beta.Bedrock.MemoryStores.Memories.Update`. Its second argument is the ID of the memory, and its third has the type `anthropic.BetaBedrockMemoryStoreMemoryUpdateParams`. The call yields two values, an `*anthropic.BetaManagedAgentsMemory` and an error.

```go
// params is an anthropic.BetaBedrockMemoryStoreMemoryUpdateParams
memory, err := client.Beta.Bedrock.MemoryStores.Memories.Update(ctx, memoryID, params)
```